**Q: I overwrote our plugin's zip at the same URL and no Claude Desktop on 3P device noticed. Should I add a build timestamp to `marketplace.json` so it always refreshes?**

Leave the timestamp out. For an unpinned marketplace, one that isn't fixed to a single version, Claude Desktop counts two things as a change: a new commit in a git marketplace, or any changed byte in a hosted `marketplace.json`. A fresh timestamp would register as a change every time, even with identical plugins.

Your zip went unseen because a new file at the same URL isn't detected until `marketplace.json` changes. Updating the archive's `sha256` there when you publish changes the file.